**Logging what an agent run consumes (Claude Managed Agents)**

A team that runs a hosted agent on Claude Managed Agents may want usage written to its own logs. The event loop already watches status events, `session.status_idle` and `session.status_terminated`, to decide when to break, and it answers tool calls that ask for confirmation. Usage needs its own branch in that loop, because the information lands on a different event, which is named `span.model_request_end`.